Messages written with `print()` never show up in CloudWatch while Anthropic's archived Long-Horizon Coding Agent Demo runs in AWS Bedrock AgentCore, its ONBOARDING.md warns. OpenTelemetry (OTEL) auto-instrumentation delivers only what passes through Python's `logging` module. For that reason `bedrock_entrypoint.py` writes with `logger.info(...)` after this setup:

```python
logging.basicConfig(level=logging.INFO, format='%(asctime)s [%(name)s] %(levelname)s %(message)s')
logger = logging.getLogger("agent.entrypoint")
```

The guide's monitoring commands pick out the relevant CloudWatch entries by matching the logger name, `agent.entrypoint`.